**stdio MCP servers (Claude Agent SDK)**

A stdio server is one kind of MCP (Model Context Protocol) server that the Claude Agent SDK can connect to. It runs as a local process and exchanges messages with your agent over standard input and standard output (stdin/stdout). This transport is intended for MCP servers that you run on the same machine as your agent. You can recognize such a server by its setup instructions, which give a command to run rather than a URL.